**Test with the system prompt and tools included**

Counting tokens for a single user message won't show how usage shifts in a model upgrade. Take a few complete requests, with their system prompt and tool definitions, and compare the usage on the old model and the new one. The number of tokens that the API adds for those two parts can change on Claude Sonnet 5.6. That holds even when the starting model is Claude Haiku 5.5, Claude Sonnet 5 or Claude Sonnet 5.5, all of which use the same tokenizer as Claude Sonnet 5.6.